A translation widget on the Claude API starts a backup request whenever the first hasn't finished by a deadline, and shows whichever returns first. After the developer moved the deadline earlier, the bill rose more than he expected.

This setup is a hedged request, and its cost follows the deadline. Each task that reaches the deadline pays for a second attempt, so the extra cost grows with the share of tasks that reach it. An earlier deadline catches more translations, including ordinary ones that were about to finish.

He can reduce the spend in two ways. Cancelling the slower attempt once the faster one finishes lowers what the second attempt costs. Moving the deadline later shrinks the share of tasks that trigger a backup, and his recorded task times show how many would reach any deadline he considers.